**Test plan: the error paths of a Go wrapper around the Claude API**

A team wraps `client.Messages.New` from the Claude API Go SDK in one function and wants a test for each way it can fail. The function under test has this shape:

```go
_, err := client.Messages.New(ctx, params)
if err != nil {
    var apierr *anthropic.Error
    if errors.As(err, &apierr) {
        switch apierr.StatusCode {
        case 404:
            // path A
        case 429:
            // path B
        default:
            // path C
        }
    } else {
        // path D
    }
}
```

Paths A, B and C all receive the same Go type. The SDK has no separate error type per HTTP status: any non-2xx response becomes an `*anthropic.Error`. A test that asserts only on the type therefore cannot show which path ran, so each case below fixes the value of `StatusCode`.

| Case | Simulated failure | Expected behavior |
|---|---|---|
| A | Response with status 404 | The failure is reported as a bad model ID or a bad resource, and no retry follows. |
| B | Response with status 429 | The wrapper backs off, then sends the request again. |
| C | Another non-2xx status, such as 400 | The `default` branch handles it as a general API error. |
| D | A transport failure, such as a `*url.Error` wrapping a `*net.OpError` | `errors.As` returns false and the `else` branch runs. |

Case B has an exception: a 429 caused by a monthly spend cap is not retryable, unlike one caused by too many requests.

Case D exercises different code from the other three. A transport-level failure is not an `*anthropic.Error`, so the `switch` never sees it, and a wrapper without the `else` branch leaves it unhandled.